Sofia is a hobbyist building a mod for Claude Code, and its pane shows a keyboard-driven dashboard. She wants the dashboard to take up the whole terminal and to respond to keys as soon as it opens.

Claude Code 2.1.334 added two things for mod authors with this goal. The first is a placement value:

```
placement: "full"
```

The second is `autoFocus` on the mod's `Client`. With both, a mod's pane can fill the terminal until the user presses Esc, and its `Client` takes keys from the start.

The full placement applies in fullscreen mode, so Sofia tests her dashboard with Claude Code in that mode. She also tells her users that Esc is the key that ends the full-terminal view.